**Which key should the verification step use?**

*Our Claude Enterprise tooling deletes projects in the new projects experience. When the last delete call ends in something other than 200, what do I call to see where things stand, and with what credentials?*

Call the Compliance API's Get project details for that project. Use a Compliance Access Key that has the read scope, `read:compliance_user_data`, and that covers the project's organization. The read and delete scopes are granted separately when a key is created, so check that the key you verify with has the read scope.

A returned project is not deleted yet. A 404 usually means it is gone, provided that a read such as List projects returned it just before the delete. A 403 or any other 404 doesn't tell you whether it is gone.